**New to the Claude Tag API here. One of our Bundles rejects my edits with `bundle_attachment_not_supported`. Can I do anything to it from code?**

You can still delete its credentials through the API. Other changes have to be made in claude.ai.

This `400` error says that the Bundle has an attachment the API doesn't support editing. Examples are the organization, an environment, a member's account, a project, a member's one-to-one chat with Claude, or an Enterprise Grid as a whole. The API refuses the request even if it would change nothing.

One form of the message lists those attachments. The other, where braces mark the varying part, reads:

```text
bundle_id: the bundle has an attachment this API doesn't support editing; its {plugins or credentials} are edited in claude.ai
```

The Claude Tag API is a beta open only to Claude Enterprise organizations.